**When a gateway refuses nearly all Claude Tag traffic as duplicates**

If almost every request from Claude Tag is refused and the refused requests share a `jti` (token ID), the gateway is probably counting normal token reuse as an attack. Signature, audience, expiry, and subject are the checks to rely on for federated agent access tokens. The thing to remove from the gateway is per-request replay detection.